**`Could not move the new copy of this plugin version into <path>`**

This Claude Code error reports that the move step of a plugin install failed. During an install, Claude Code downloads a fresh copy of the plugin's files and moves it into that version's folder in the plugin cache. The usual cause of failure is another program using the folder while the install ran. The message includes the file-system code in parentheses, such as `ENOTEMPTY`, and `<path>` names the version folder, for example `/home/user/.claude/plugins/cache/acme-tools/formatter/1.2.0`.